**I've been running Claude Enterprise for a while, and my understanding is that the security center results can only be viewed on the page in Organization settings, with no programmatic access. Have I got that right?**

No, there is an API route. Organizations that have the Compliance API can read the same results through that API, so the security center's findings are not limited to the page itself. The condition matters: this access applies to organizations with the Compliance API. The security center entered beta for Claude Enterprise on November 5, 2026, and compares security settings for chat, Cowork, and Claude Code with Anthropic's configuration best practices.